Students in a debate-practice app receive briefing notes on each motion, and its Ruby developer wants Claude to produce a whole term's worth in one submission. She knows which model, length limit and prompt she wants, but is unsure where they belong in a bulk request.

With Message Batches in the Claude Ruby SDK, those settings go in each request's `params` hash, next to the `custom_id` that labels the request:

```ruby
batch = client.messages.batches.create(
  requests: [{
    custom_id: "request-1",
    params: {
      model: :"claude-opus-5-6",
      max_tokens: 16000,
      messages: [{ role: "user", content: "Summarize climate change impacts" }]
    }
  }]
)
```

Here `model` is written as the Symbol `:"claude-opus-5-6"`, `max_tokens` is 16000, and `messages` holds one user turn. Every further motion becomes another hash in `requests`, with its own `custom_id` and `params`. One limit applies: `params` doesn't take `BaseTool` or `BaseModel` classes, only hashes.